An internal dashboard at a film post-production company lists the Cloud Storage buckets tied to each Google Cloud project that uses Claude on Google Cloud's Agent Platform. Rafael, who maintains it, updates the list by hand after every settings change and wants to fill it from the API reply instead.

The reply from the Claude API's beta Update Google-Managed Project Data Controls endpoint includes a `storage` object for the customer-owned storage control. Anthropic's example response shows it like this, with placeholder values:

```json
"storage": {
  "retired_buckets": [
    {
      "bucket_name": "bucket_name",
      "expires_at": "2019-12-27T18:11:19.117Z",
      "project_number": "project_number",
      "region": "us"
    }
  ],
  "type": "disabled"
}
```

Here `type` is `"disabled"`, and `retired_buckets` is an array whose entries each carry `bucket_name`, `expires_at`, `project_number` and `region`, a code such as `"us"`. Rafael maps those four fields to columns in a table of retired buckets and displays `type` above it.